**Anatomy of an MCP connector request in Go, field by field (beta)**

The MCP connector is a beta Claude API feature that brings the tools of an MCP server, identified by its URL, into a request. Here is a complete call in the Anthropic Go SDK:

```go
response, err := client.Beta.Messages.New(ctx, anthropic.BetaMessageNewParams{
    Model:     "claude-opus-5-6",
    MaxTokens: 16000,
    Betas:     []anthropic.AnthropicBeta{anthropic.AnthropicBetaMCPClient2025_11_20},
    MCPServers: []anthropic.BetaRequestMCPServerURLDefinitionParam{
        {URL: "https://mcp.example.com/mcp", Name: "my-server"},
    },
    Tools: []anthropic.BetaToolUnionParam{
        {OfMCPToolset: &anthropic.BetaMCPToolsetParam{
            MCPServerName: "my-server",
        }},
    },
    Messages: []anthropic.BetaMessageParam{
        anthropic.NewBetaUserMessage(anthropic.NewBetaTextBlock("List my open tickets")),
    },
})
```

**The method and `Betas`.** Because the connector is in beta, the call goes through `client.Beta.Messages.New`, takes `anthropic.BetaMessageNewParams`, and lists the constant `anthropic.AnthropicBetaMCPClient2025_11_20`.

**`MCPServers`.** Each `anthropic.BetaRequestMCPServerURLDefinitionParam` describes one server with two values: the `URL` where it is found and the `Name` that the request gives it.

**`Tools`.** The slice holds `anthropic.BetaToolUnionParam` values. The connector's entry, called a toolset, is a pointer to `anthropic.BetaMCPToolsetParam` assigned to `OfMCPToolset`.

**The link between the two.** The string `"my-server"` occurs twice on purpose. The server definition and the toolset are two halves of one configuration, the same request needs both, and `MCPServerName` has to name the server that `MCPServers` declares.

**Fields left out above.** A toolset can also hold `DefaultConfig` and a per-tool `Configs` map. Together they produce allowlist mode, where tools are off by default and chosen ones are switched on by name: `DefaultConfig` is set to `anthropic.BetaMCPToolDefaultConfigParam{Enabled: anthropic.Bool(false)}`, and `Configs` has an entry such as `"search_tickets": {Enabled: anthropic.Bool(true)}`.